**First time managing Macs here. Where in the configuration profile does a fixed proxy for Claude Desktop on 3P go?**

Put it in the `com.anthropic.claudefordesktop` payload of the configuration profile that you deploy with MDM. The key is `egressProxyUrl`, and its value is the proxy's address as a string:

```xml
<key>egressProxyUrl</key>
<string>http://proxy.example.com:8080</string>
```

Replace the example address with your own, starting it with `http://` or `https://` and leaving out any user name and password. Once the profile is on the Mac, quit and reopen Claude Desktop, because the app reads the key once at launch. Pinning works in Claude Desktop 1.44121.1 or later; older releases ignore the key and keep using the macOS proxy settings.